Lena has just inherited a customer from a colleague, and a renewal conversation is coming. She needs to know how the account is doing and what was said before she arrived.

The call-prep skill in the Common Room plugin for Claude builds that picture by following the plugin's account-research skill, with priorities set for a call:

- recent product signals
- open opportunities or the renewal timeline
- risk signals, namely declining usage, support tickets and churned seats
- key recent events, namely funding, executive change and a new hire

In the account's activity history, Claude prioritizes Gong and call recording activities, because they show what was said in earlier conversations. The skill also tells Claude not to filter out call recordings by activity origin, so Lena's briefing can draw on recordings whatever their origin.